A scheduling bot for an accounting-software vendor should offer calendar slots whenever a prospect's email asks for a demo. Its Ruby developer sent a JSON schema in `output_config` to `claude-opus-5-6` and expected a ready-made hash back, but he sees only a list of content blocks.

This is how structured outputs works with a raw schema in the Claude Ruby SDK. The feature makes the response follow the schema, and the result is delivered as JSON text inside a content block. Find the block whose type is `:text`, then parse it:

```ruby
text = response.content.find { it.type == :text }.text
contact = JSON.parse(text)
p contact["demo_requested"]
```

`JSON.parse(text)` returns a hash whose keys are strings. With a schema requiring `name`, `email`, `plan_interest` and `demo_requested`, an email asking for a demo yields pairs such as `"demo_requested" => true`, so the bot looks values up with `"demo_requested"` in quotes.